# Questions from a claude.ai Workspace Owner About Member Data Export

**Why are members asking me to enable export?**
They want to use Import in Claude Desktop on third-party (3P). Import copies a person's claude.ai conversations and projects into the app's local session store, along with tasks and Code sessions already on the machine from an earlier install. From there the person can carry on work begun on claude.ai using the organization's own inference provider. For a Team or Enterprise workspace, the claude.ai part depends on member data export.

**Where is the setting?**
On claude.ai, go to **Organization settings > Data and privacy** and switch on **Allow members to export their own data**. Workspace owners are the only people who see this control.

**What if I'm an owner and the page shows no such toggle?**
Turning it on yourself isn't possible then, and the next step is to contact Anthropic support.

**Will members be able to download each other's conversations?**
No. The toggle doesn't expose one member's data to another. Each member can download their own history and nothing else.

**Can a HIPAA-ready organization enable it?**
It can't. Member data export can't be turned on in a HIPAA-ready organization. Because both ways of importing claude.ai chats and projects, signing in and choosing a downloaded file, require it, neither is available to that organization's members.

**Does that leave those members anything to import?**
They can still import tasks and Code sessions already on their computer, provided the Claude Desktop administrator hasn't set `allowedOrganizationUuids` under `claudeAiImport` in the managed configuration.